**Q: Can you walk me through trying out a single tool on my MCP server by hand?**

Use the MCP Inspector, the browser-based tester that the Python MCP SDK starts with `mcp dev mcp_server.py`. Suppose your server has a tool called `read_doc_contents` that takes a document ID:

1. In the Tools tab, select `read_doc_contents` from the list.
2. Type a document ID, such as `deposition.md`, into the `doc_id` field.
3. Click "Execute Tool". In version 1 of the inspector, this button is labeled "Run Tool".
4. Look at the result to confirm that it reports success and that the output is what you expected.

The same steps apply to your own tools, with their own input fields. `mcp dev` now opens version 2, which needs Node.js 22.19 or later.